**Pricing that matches a more detailed rate card**

A finance analyst maintains the model rates configured in Claude Desktop. Her rate card has separate lines for one-hour cache writes and for long prompts, which she has been tracking in a side spreadsheet. She also wants a price multiplier of 1.2.

Claude Desktop v20.24353.0 (2027-01-05) covered both needs. Entries in the managed setting `inferenceModelPricing` gained `cacheWrite1hPerMtok`, the rate for 1-hour cache writes, and `longPrompt`, the rates for long prompts. The same release raised the highest value of `inferenceModelPricingMultiplier` from 1 to 10, so 1.2 became valid.

The multiplier carries a warning. Older versions ignore a value above 1 and can block WSL (Windows Subsystem for Linux) sessions. Before setting 1.2, she asks IT to confirm that every device has reached v20.24353.0, starting with the developers who work in WSL.